**Working through a backlog, then exiting**

Suppose a job should clear whatever sessions are queued for a self-hosted Claude Managed Agents environment (beta) and then finish, instead of sitting there until more work shows up. The SDK work poller, which claims items from that queue for your loop, can stop polling as soon as the queue is empty. You create the poller with `work.poller()` in Python, `new WorkPoller()` in TypeScript or `environments.NewWorkPoller()` in Go, and the option that selects this stop-when-empty behavior is `drain` (`Drain` in the Go SDK).